Priya runs the Claude apps gateway for a robotics firm. Engineers report that hard refactoring turns in Claude Code fail after Claude thinks for a long time, and her proxy logs show one or two requests of roughly 12.5 minutes followed by a run of `504` errors. She has no idea how long the longest thinking pause really is.

The setting to raise is `CLAUDE_STREAM_IDLE_TIMEOUT_MS`, an environment variable that governs when Claude Code ends a stream that is receiving only pings while Claude thinks. The right value keeps the stream open through the longest thinking pause. An administrator who doesn't know that length should start with `1800000`. Priya delivers the value through a gateway policy in `gateway.yaml`. Raising only the proxy's timeout is not enough, because requests without streaming still fail once a reply exceeds Claude Code's own wait, 300 seconds by default.